**One of our engineers uses two models in Claude Code during the day. I expect the usage report to give her one row per model. Right?**

No, the models are listed inside a record. In the Claude Code Usage Report (beta endpoint `GET /v1/organizations/usage_report/claude_code`), each record has a `model_breakdown` array with one entry per model, so a single record can cover several models. A user's record for one day can, for instance, hold one entry for `claude-opus-5-5` and a second entry for `claude-sonnet-5-5`, each with its own tokens and estimated cost.

Loop over the whole array instead of reading only the first element, or you will miss usage. Rows do split on a different axis: remote and local usage are reported as separate rows, marked by `is_remote`.